**A configured telemetry attribute never arrives from a desktop-launched session**

A custom attribute can be in the right settings file and still not reach the telemetry backend when the desktop app launches the Claude Code session. Something else may have set the variable first, and a value present in the launch environment can win over settings files. Look in the debug log, which can report the ignored variable by name. A third-party Claude Desktop deployment that supplies an OTLP endpoint in its environment is one such source, since that environment also carries Desktop's own value for `OTEL_RESOURCE_ATTRIBUTES`.